**Questions Java developers ask after their first streamed Claude request**

*I already see text arriving. Why add an accumulator?*
Printed text is only part of the response. In the Anthropic Java SDK, `MessageAccumulator` takes the streaming events and builds the final message with its content, tool calls, stop reason and usage. Use it rather than joining the deltas, the incremental pieces of the reply, in your own code.

*Which packages hold the streaming types?*

```java
import com.anthropic.core.http.StreamResponse;
import com.anthropic.helpers.MessageAccumulator;
import com.anthropic.models.messages.Message;
import com.anthropic.models.messages.RawMessageStreamEvent;
```

*My request goes through `client.beta().messages()`. Does anything change?*
The accumulator class changes. Streams from `client.beta().messages()` call for `BetaMessageAccumulator`, while `MessageAccumulator` goes with `client.messages()`.

*Can a streamed request with structured output give me a typed result?*
It can. Pass your class to the accumulator, as in `accumulator.message(BookList.class)`, and you receive the typed message. `BookList` stands for the class that describes your output. The form with no argument, `accumulator.message()`, returns the plain `Message` and throws unless the stream was read to its end.

*If I use the SDK's tool runner, do I give up streaming?*
No. The tool runner, which executes tool calls for you, has a streaming mode: `toolRunner.streaming()` yields one `StreamResponse` for each turn, and the tools still run.

*Does the streaming tool runner protect my tools from bad arguments?*
Only in part. A call that `max_tokens` cut off is skipped. A call whose input is invalid JSON is run anyway, so each tool has to check its own input.